While writing a desktop MCP client, Tomasz adds support for subscribing to upstream happenings such as repository pushes. He'd like servers to know that his client understands these subscriptions, and he has been considering a custom field of his own.

A standard way already exists. SEP-3415 (created 2026-10-05), which defines the MCP Events extension for protocol revision `2026-07-28` and later, lets a client declare the extension's identifier with an empty settings object in its per-request capabilities, which travel in the request's `_meta`:

```jsonc
{
  "params": {
    "_meta": {
      "io.modelcontextprotocol/clientCapabilities": {
        "extensions": {
          "io.modelcontextprotocol/events": {}
        }
      }
    }
  }
}
```

The identifier is the same one that servers advertise. The declaration is a MAY: it indicates that the client understands Events, and Tomasz is free to omit it.